A bicycle rental company has changed its late-return rules, and Tomás, the operations coordinator, notices that the automated support assistant still gives customers the old answer. He wants to correct what it knows and adjust how it is set up, ideally from the Claude window that he already has open.

The company's assistant is a customer support AI Agent built with Quickchat AI, so the Quickchat AI plugin from the Claude marketplace applies. Its listing says that a user can improve four parts of the AI Agent without leaving Claude: its knowledge, its settings, its AI Actions and its Procedures. AI Actions and Procedures are the names that the listing gives to two of those parts. For the outdated late-return answer, Tomás can work on the AI Agent's knowledge, and the other three parts can be improved from Claude as well.